**Q: Our finance team runs on NetSuite. Which calls would the business-pulse skill make to fill in the money part of the report?**

The business-pulse skill in Anthropic's Small Business plugin maps NetSuite to two tools: `ns_runReport` and `ns_runCustomSuiteQL`. Its `data_sources.md` file lists them together on a single line covering cash, receivables and profit and loss (P&L), with the note "Same metrics, same section". NetSuite data therefore lands in the Cash & Finance section and covers the same metrics as the other supported ledgers, which are MYOB, QuickBooks, Xero and Zoho Books. The skill treats all five as peers and uses whichever one is connected.